Marta, a platform engineer at a logistics company, has a storage bucket in her company's cloud account that is registered with the Claude API. It still sits in a pending state, and she wants it checked and put into service. The call for this is Activate External Storage, a beta method of the Claude API. External Storage is the API's name for a bucket in the organization's own cloud account, and this method verifies pending External Storage and makes it available.

Marta sends a POST request with the storage's ID in the path:

```
POST /v1/organizations/external_storage/{external_storage_id}/activate
```

Verification happens only for pending storage. If her bucket were already available, active or draining, the method would hand it back unchanged and run no check.